A compliance analyst has an internal privacy write-up on file, and a regulator has sent an inquiry. He wonders whether forwarding the document is any different from having written it. The pia-generation skill in Anthropic's privacy-legal plugin draws a firm line here. Producing an internal Privacy Impact Assessment is research and documentation. Submitting a DPIA to a supervisory authority, or voluntarily disclosing one to a regulator in response to an inquiry, is the consequential act. The skill explains why: "the document becomes part of the supervisory record and any material omission or error becomes enforcement exposure." For that reason it places a gate before submission. It also notes that it produces the internal assessment only and does not write a DPIA for a supervisory authority, which is a more formal document with specific regulatory requirements.